**If I send a single matcher field when updating a Claude API federation rule, does it get merged with the ones already there? And can I point the rule at another issuer?**

Nothing is merged. On `POST /v1/organizations/federation_rules/{federation_rule_id}`, `match` (the conditions an incoming identity must satisfy) is swapped out as one whole object whenever you set it, so include every matcher field you want to keep. All populated matcher fields have to pass for the rule to apply. `target` behaves the same way: setting it replaces the entire object, and at present it is always a `service_account` target.

As for the issuer, you can't change it. `issuer_id` is immutable, so an update cannot move a rule to a different issuer.